**New rules and a full context window, halfway through a session**

An hour into a Claude Fable 5.2 agent session, the application needs to add an instruction and also free up context. Rewriting `system`, swapping `tools` or deleting messages client-side would invalidate later thinking blocks and draw a 400 error. The instruction goes in a new `role: "system"` message instead, where the platform provides mid-conversation system messages, and the trimming is left to server-side compaction or context editing. With `system` and `tools` untouched since the start, the history stays append-only.